`zoomSdk.config()` is the call that every Zoom App starts with, according to the zoom-apps-sdk skill of the partner-built Zoom plugin in Anthropic's knowledge-work-plugins repository. Its `capabilities` array lists all the Zoom Apps SDK APIs the app will use, and `version` is `'0.16'`.

```javascript
import zoomSdk from '@zoom/appssdk';

const configResponse = await zoomSdk.config({
  capabilities: [
    'getMeetingContext',
    'getUserContext',
    'shareApp',
    'openUrl',
    'authorize',
    'onAuthorized'
  ],
  version: '0.16'
});
```

The response contains `runningContext`, `clientVersion` and `unsupportedApis`, which holds the APIs that the user's client version does not support.